**Q: What makes a good question when a Claude Code slash command prompts the user?**

The plugin-dev plugin's command-development skill, in its interactive-commands reference, gives five question-design practices for AskUserQuestion, the tool a slash command uses to ask the user to choose among options:

1. **Clear and specific:** the question should be unambiguous.
2. **Concise header:** the short label attached to the question stays within 12 characters for clean display.
3. **Helpful options:** labels are clear, and descriptions explain the trade-offs.
4. **Appropriate count:** each question has 2-4 options, and each call has 1-4 questions.
5. **Logical order:** the questions flow naturally from one to the next.